**Is `organization_id` required on plugin list calls? What happens if I skip it?**

That depends on whether your key has an organization of its own. On the Claude Enterprise Plugins API, `organization_id` is a query parameter for `GET` endpoints that names which linked organization to read. Leave it off and the request reads the organization in which the key was created. A call to `GET /v1/organizations/plugins` from a `read:plugins` key, for instance, needs no parameter to list that key's own organization.

The exception is a key with no organization of its own. It must pass `organization_id` every time. The value is the organization UUID from claude.ai's settings or its `org_`-prefixed form.